**Before I demo this to my team, can you confirm that the commerce-agents merchant agent can't apply a change without approval, and that checkout takes no money?**

Both points are correct. The CLAUDE.md of anthropics/commerce-agents sets four safety rules. Third-party content is treated as fenced data. Writes are provenance-gated and capped in code. The `checkout` tool charges nothing; according to the repository's README, it renders the cart for the host to complete. Merchant writes apply only through host approval, and the README adds that every merchant write is staged until a person approves it. The README also says that business rules, authorization and compliance are left to the deployment. The repository's `docs/` folder includes a `safety.md` file.